Nobody at a regional gym chain has ever tracked which marketing leads to memberships, and the new marketing hire has to pick a starting point.

The practical guidance on attribution, the crediting of marketing touchpoints for a conversion, in the performance-report skill of Anthropic's marketing plugin says to start with last-touch attribution when no model is in place, because it is the simplest and most actionable. Last touch gives all credit to the final interaction. Comparing it with first touch, which credits the first interaction, shows which channels drive awareness and which drive conversion.

The skill adds that multi-touch attribution is better than single-touch, but any model is better than none. It also warns that no model is perfect, so attribution should be used directionally and not as absolute truth. The hire can begin with last touch and treat its figures as indications.